A marketing assistant asks, in one response, for a quick contact lookup and a campaign simulation that takes minutes. The developer's loop holds both answers until the simulation ends, so the user stares at a spinner.

Async tools on the Messages API solve this for custom tools on Claude Opus 4.8 and newer models, with no beta header of their own. To make the simulation call async, send as its first result a `tool_result` block whose `status` is `"running"`. The lookup's ordinary result goes in that same message, as usual. Claude can then keep working while the simulation runs.

The running result's `content` should be short, say that work continues and include an identifier such as a job ID. The outcome follows in a later `tool_result` for the same call. The simulation tool's definition stays unchanged, but `tools` must include the wait tool, `wait_20261101`.